The **Web search** switch is on the **Capabilities** page of the Enterprise Admin Console. Starting with Claude Desktop 20.10192.0, it is also on the **Capabilities** page of the in-app configuration window. For Claude Desktop on third-party (3P), turning the switch off adds `WebSearch` to `disabledBuiltinTools`, the list of removed built-in tools. The result is that Web Search alone goes away, and the administrator doesn't have to write the list by hand.